**Assembling a monthly register from Xero**

Anthropic's Small Business plugin, in the GitHub repository anthropics/knowledge-work-plugins, contains a skill called month-end-prep. Its reference file for Xero ledgers, xero-reconcile.md, is a sibling of quickbooks-reconcile.md. Both paths follow the same close sequence and produce the same packet. They part ways in what is read and in what counts as "needs attention", because Xero's data model is different.

One read is the profit and loss report. Claude calls `get_profit_and_loss` for the target month, from its first day to its last, on accrual basis unless the owner runs cash, and takes four figures: total revenue, gross profit, net income and total operating expenses. The reference notes that its tool names come from the Xero connector's published surface, and that each should be confirmed against the connected server before the first live close.

The register, meaning every line item for the month, takes more work, since Xero offers no single read for it. The skill builds it from three separate pulls:

- `get_bills` with `include_line_items=true` returns supplier invoices, paid and unpaid.
- `get_invoices` with `include_line_items=true` returns customer invoices, paid and unpaid.
- `get_bank_account_transactions` returns bank-feed lines, reconciled and unreconciled.

The third tool cannot stand in for the whole register, and its own description says not to treat it that way. The coded detail lives on bills and invoices, while the bank queue shows what has and has not been matched.

Claude states this scope in the close packet. The "Reconciled" line reads: "Xero (ledger: bills, invoices, and bank transactions for the month)." An accountant reading it then knows that the register was put together from documents plus bank lines and was not exported as one report.